**Numbers card: versions, lifetimes and ports in the MCP tunnels quickstart**

Seven numbers describe most of the local Docker Compose setup for MCP tunnels on Claude Platform, a research preview feature.

**1.1.1** is the oldest OpenSSL version the setup accepts. Most Linux distributions and macOS already include OpenSSL, while on Windows you install it and add the `openssl` binary to your `PATH`. The same machine also needs Docker, Docker Compose and outbound access to the internet.

**2048** is the RSA key size (`rsa:2048`) for both certificates you generate.

**3650** days is the validity of the certificate authority (CA) certificate, `data/ca.crt`. Its key is `data/ca.key` and its subject is `/CN=mcp-tunnel-ca`.

**90** days is the validity of `data/tls.crt`, the server certificate that the CA signs. Its key is `data/tls.key`, and the proxy container relies on it to terminate inner TLS.

**8080** is the proxy's port, set by `listen_addr: ":8080"`. The `cloudflared` container runs `tunnel --no-autoupdate run --url http://localhost:8080` under `network_mode: "service:mcp-proxy"`. It reads its token from the `TUNNEL_TOKEN` environment variable, whereas the domain is set in the proxy's `tunnel_domain` field.

**9000** is the port of the sample Python MCP server, `hello_server.py`. It builds an `MCPServer("hello-server")` imported from `mcp.server`, registers a single `hello` tool with `@mcp.tool()`, and starts with:

```python
mcp.run(transport="streamable-http", host="0.0.0.0", port=9000, stateless_http=True)
```

**3.13** is the Python version in `python:3.13-slim`, the image behind the `hello-mcp` service. That service works in `/app`, sees the script read-only at `/app/hello_server.py`, and launches it with `sh -c "pip install --quiet mcp && python hello_server.py"`.